A blocked action in Claude Code should explain itself, so that the engineer learns why it stopped and how to get approval. When a `PreToolUse` hook denies a tool call, Claude is the reader of the accompanying text and relays it, which is why a production gate's denial says to open a change ticket and call `release` again with its number. When the hook asks, the person reads the text directly, as with this staging prompt:

```json
"permissionDecisionReason": "This ships 4f2c9e1 to staging. Approve only if you own this release."
```

Both kinds of message travel in the same field, `permissionDecisionReason`.